# How to remove a workspace from a telemetry destination with curl on the Claude API

These steps use the Claude API's beta Remove a Telemetry Destination Workspace endpoint, which takes a single workspace off the workspace list of a telemetry destination.

**1. Collect the two IDs.** Both are string path parameters. `destination_id` identifies the destination and looks like `tdst_...`. `workspace_id` identifies the workspace being removed and looks like `wrkspc_...`. Store them in the shell variables `DESTINATION_ID` and `WORKSPACE_ID`.

**2. Decide on headers.** The endpoint accepts `anthropic-version`, a string, and `anthropic-beta`, an array of AnthropicBeta values. Each of the two is optional. The request below sets `anthropic-version` and sends the API key as a bearer token.

**3. Send the DELETE request.**

```bash
curl https://api.anthropic.com/v1/organizations/telemetry_destinations/$DESTINATION_ID/workspaces/$WORKSPACE_ID \
    -X DELETE \
    -H 'anthropic-version: 2026-10-21' \
    -H "Authorization: Bearer $ANTHROPIC_API_KEY"
```

**4. Read the confirmation.** A successful call returns status 200 with a `BetaDeletedTelemetryDestinationWorkspace` object, which confirms that the workspace came off the destination's list:

```json
{
  "telemetry_destination_id": "telemetry_destination_id",
  "type": "telemetry_destination_workspace_deleted",
  "workspace_id": "workspace_id"
}
```

The `type` value is `telemetry_destination_workspace_deleted`, and the other two fields are `telemetry_destination_id` and `workspace_id`.

Before step 3, check which kind of list the destination has. Removal from an `include` list stops the workspace's spans from reaching the destination, while removal from an `exclude` list starts them.